Reaching the end of `await foreach` over a Claude Managed Agents (beta) event stream doesn't prove that the agent's turn is complete; the stream may close early. A C# client tells the cases apart by whether it saw a final status, meaning termination or an idle other than requires-action. Without one, it should reconnect. A boolean named `done`, tested after the loop, captures this:

```csharp
bool done = false;
await foreach (var e in stream.Enumerate())
{
    done = e.Value is BetaManagedAgentsSessionStatusTerminatedEvent
        || (e.Value is BetaManagedAgentsSessionStatusIdleEvent idle
            && idle.StopReason.Value is not BetaManagedAgentsSessionRequiresAction);
    if (done) break;
}
if (!done) throw new IOException("The stream ended before the turn did; reconnect.");
```